**Pointing self-hosted Claude Managed Agents at HashiCorp Vault. What's mandatory and what can I skip?**

With `secret_store.type: hashicorp_vault`, you need `secret_store.address`, which is the Vault server's `https://` URL, and exactly one login method out of `token_file`, `kubernetes`, and `approle`. As with any store type, `secret_store.prefix` is required, and for Vault it ends with `/`.

```yaml
secret_store:
  type: hashicorp_vault
  prefix: agents/
  address: https://vault.example.com
  token_file: /run/vault/token
```

Three settings are optional. `secret_store.mount` is the path of the KV version 2 secrets engine and defaults to `secret`. `secret_store.namespace` names the Vault Enterprise namespace that holds the mount and the login method. `secret_store.ca_cert_file` points to a PEM file with the certificate authority that signed Vault's certificate.